**Q: Minimum request body for creating an organization invite in the Claude API?**

Two fields are required by `POST /v1/organizations/invites`: `email`, a string in email format, and `role`, the role for the invited user.

```json
{
  "email": "user@example.com",
  "role": "user"
}
```

The possible `role` values are `billing`, `claude_code_user`, `developer`, `managed` and `user`, but the organization type decides which of them are accepted. Console and API organizations take `user`, `developer`, `billing` and `claude_code_user`, while Claude Enterprise organizations take `user` and `managed`.

A third field, `rbac_group_ids`, is optional. It lists RBAC (role-based access control) group IDs to assign when the invite is accepted, and a non-empty array works only for a Claude Enterprise organization with RBAC groups, using a key with the `write:rbac_groups` scope.